**How a host serves one reply from the commerce-agents shopping agent**

Answering a customer with the anthropics/commerce-agents shopping agent takes a host application four steps. It holds provenance and cart state for the whole session in one `ShoppingSessionState()`, identifies the session and user with a `ShoppingSessionContext`, sends each event out through `to_sse`, and, once the reply is done, triggers memory extraction on `memory_model`. The last two steps use the `stream_turn` and `update_memory` methods of `ShoppingAgent`, shown here as `agent`.

```python
from commerce_common.streaming import to_sse
from shopping_agent import ShoppingSessionContext, ShoppingSessionState

state = ShoppingSessionState()
session = ShoppingSessionContext(session_id=sid, user_id=uid)
async for event in agent.stream_turn(messages, session, state):
    send(to_sse(event))
await agent.update_memory(messages, session)
```